An Enterprise organization that wants the transcript of a Claude Science session, or of a Claude for Microsoft 365 session held in Excel, PowerPoint, Word, or Outlook, can get it from the Compliance API local session endpoints. One condition applies: Anthropic's changelog on claude.com marks these session types as beta. Only Cowork and Claude Code sessions were named as generally available when Compliance API session transcripts came out of beta.